**A compaction block replaces the messages it summarizes**

A compaction block summarizes earlier messages of a Claude API conversation. Sending one without removing those messages is one cause of the 400 error "The block is bound to a different conversation" on models with preserved thinking, such as `claude-opus-5-6`. That error means a thinking block failed the prefix check, and it names the change where the API can tell. When it names none, compare the requests yourself, and check whether the compaction block and the summarized messages went out together.